A portfolio manager reading on a train wants every line from sales down to profit, past and forecast, without opening a spreadsheet. Reports that print five summary rows force him back to the Excel file.

Task 5 (Report Assembly) of the initiating-coverage skill, in the equity-research plugin of Anthropic's financial-services repository, puts the whole statement in the report. Under a level 3 heading, 'Historical Income Statement', Claude is told to use the XLSX skill to extract the entire Income Statement tab of Task 2's financial model, 40-50 rows, and create a Word table from it. All year columns are kept: the workflow shows historical years 2020A-2024A plus projected years 2025E-2029E. All line items are kept too, including Revenue, COGS (cost of goods sold), Gross Profit, Operating Expenses, EBITDA and Net Income.